**Are thinking blocks just plain history that I can copy into a new message thread along with updated tool definitions?**

On several models, no. Message threads (beta on the Messages API, header `message-threads-2026-08-12`) accept `system` and `tools` only on the create request, so new values require a new thread carrying the full conversation. On Claude Fable 5.2, Claude Mythos 5.2, Claude Fable 5.1, Claude Mythos 5.1, Claude Opus 5.6, Claude Opus 5.5, Claude Sonnet 5.6, Claude Sonnet 5.5 and Claude Haiku 5.5, changing `system` or `tools` this way invalidates the `thinking` and `redacted_thinking` blocks already in that conversation. Send them anyway and the create request can return a 400. Leave out every block of both types, and the model answers without that earlier reasoning.